**Q: The proposal-builder skill in Anthropic's Small Business plugin opens by repeating what the customer wants. Isn't that just filler? They already know what they asked for.**

The skill says outright that it is not filler. Its fallback structure places "What you asked for" directly after the header: two or three sentences that restate the customer's need in the customer's own words, pulled from discovery, meaning what was learned about the job before the proposal was written. The skill's reasoning is that customers scan a proposal to see whether the vendor actually understood the job. It also claims that most proposals fail that test in the first paragraph, which is why the restatement uses the customer's wording rather than the vendor's.